"Which project is most profitable?" is the kind of question that might otherwise call for building a dashboard. One app builder in the Claude marketplace says a user can pose it in plain language and get an answer, because the data inside each app turns into a living model of the user's business. That claim is made in the listing for Caffeine, the AI app builder that works with Claude through a connector.